`--output` is the curl option to use when saving a Claude Enterprise file from the Compliance API, because `--remote-header-name` (`-J`) doesn't read the `filename*` form in which these downloads send their name. Scripts can take the name from the `filename` field in the chat messages or Get file metadata response, or decode `filename*`. That name is untrusted as a path: reduce it to the base name, permit only characters that are safe on your filesystem, and reject names starting with `-` or `.`.